The `tags.` and `tags[` prefixes mark two different project tag forms in the Usage and Cost Analytics API (beta header `analytics-usage-cost-2026-08-24`). A group-by value begins with `tags.` and gives one row for each value of the tag. A filter begins with `tags[` and keeps only usage that has the given value.

```text
group_by[]=tags.claude_project[cost_code]
tags[claude_project][cost_code][]=CC-4410
```

Here `cost_code` and `CC-4410` stand for the organization's own key and value, while `claude_project` is literal. In cURL, the `-g` option sends the brackets as written.